An engineering manager at a logistics firm wants her team to understand how Claude can be set up for their recurring jobs, but their schedules never line up for a live session, and she wants real technical depth rather than a short overview.

Anthropic's webinar "Agent Skills: Transform Claude from Assistant to Specialized Agent" fits both needs. It is available on demand, so each engineer can watch it when time allows, and it is billed as a technical deep dive. The presenter is Marius Buleandra, a member of Anthropic's Applied AI team and a former YC founder. In it he explains how Agent Skills can automate tasks that used to take hours and shows viewers how to build their own custom skills. The webinar is listed among the resources on claude.com.